**Claude Code automation options**

Claude Code offers four ways to automate work, arranged from least to build to most control. Cloud scheduled tasks (formerly called routines, currently a research preview) run on Anthropic's managed infrastructure with nothing to build or host, and they are the default for repeat work. Headless mode, started with `-p`, suits jobs that need your pipeline and data piped through a script. The `--bare` flag serves CI that needs an identical setup on every machine. The Agent SDK covers work that belongs inside your own product. Begin with cloud scheduled tasks and move along the list only when a job needs the extra control.